**If we move cached workloads from Claude Fable 5 to a newer model, does the cache-read discount carry over unchanged?**

It depends on the destination, because a prompt cache read is priced as a share of the base input price and that share differs by model:

- **2.5%:** Claude Fable 5.2, Claude Mythos 5.2, Claude Fable 5.1, Claude Mythos 5.1
- **5%:** Claude Opus 5.6, Claude Opus 5.5, Claude Sonnet 5.6, Claude Sonnet 5.5
- **10%:** other models, including Claude Fable 5

Applied to base input prices, a million cache-read tokens cost $1 on Claude Fable 5 (10% of $10), $0.20 on Claude Fable 5.2 (2.5% of $8), $0.20 on Claude Opus 5.6 (5% of $4) and $0.10 on Claude Sonnet 5.6 (5% of $2). Look up the rate for each model separately.